Dispatchers at a moving company have three wishes for their quoting agent on Claude Managed Agents: to see what it has remembered, to fix a wrong note about stair fees, and to load the rate sheet before any session runs. So far they have tried to do all three by chatting with it.

The agent's notes sit in a memory store, a collection of text files that persists across sessions (public beta, `agent-memory-2026-07-22`). The application can manage it directly through host-side calls, which in the Python SDK live under `client.beta.memory_stores.memories`:

- `list` and `retrieve` support review workflows.
- `update` corrects a bad memory, addressed by its `mem_...` ID.
- `create` seeds the store out-of-band at a given path.

```python
client.beta.memory_stores.memories.create(
    store.id,
    path="/rates/stairs.md",
    content="Stair fees apply above the second floor.",
)
```

Seeded content must never include credentials, API keys or tokens, because memories are returned verbatim into later sessions.